A solo app developer on a Max plan reads her usage suggestions each morning and then retypes each one as a request to Claude. Claude Code v2.1.305 or later has a shortcut for this. When the `/usage` footer shows a hint like `f to fix 2 of 3`, pressing `f` makes Claude Code act on the recommendations it is able to handle.

The work happens in two stages. First, once any turn in progress has finished, Claude Code runs every `/effort` command that appears in a row without `run` before it. Next, Claude receives a single prompt containing one step for each remaining row it can act on. That prompt tells Claude to show her every change before making it. The recommendations appear on Pro, Max, Ultra, Team, and Enterprise plans.